**Stamping a code on a project from a script**

Leila builds internal tools at an architecture practice. When a job is approved, she wants its charge code attached to the matching Claude project without anyone opening the app.

On Claude Enterprise, the Admin API sets project tags, where a tag such as `cost_code` is the category and CC-1042 is the value. She uses a key with the `read:project_tags` and `write:project_tags` scopes, created by the Primary Owner, and sends:

```
POST /v1/organizations/apps/projects/claude_proj_.../tags
anthropic-version: 2026-10-21
anthropic-beta: ce-project-tags-2026-10-09

{"tags": {"cost_code": "CC-1042"}}
```

The path takes the project's `claude_proj_` ID, not the ID in its URL; the new version of projects uses the `chan_` ID from the URL. The tag must already exist, because this API can't create one. The API is in beta, so paths and names may change.